Calling Zoom Contact Center web SDK methods before the readiness event is what leaves `zoomCampaignSdk` undefined, according to the web troubleshooting guide of the partner-built Zoom plugin in Anthropic's knowledge-work-plugins repository. The remedy is a matter of order. Code that uses the SDK should hold its method calls until readiness has been signalled and make them only afterward. That signal is the event called `zoomCampaignSdk:ready`.